A numbered list in place of prose, a rephrased sentence or an added code example did not cost an answer its passing grade in the recorded evaluation of the Claude Cookbook RAG (retrieval augmented generation) guide from July 2, 2024. What mattered was whether the critical information in the reference answer was present and uncontradicted. Merging two separate release dates into a single date counted as a critical factual error, and that answer received `<is_correct>false</is_correct>`. This substance-based grading came from the judge model, which in that run was Claude 3.5 Sonnet.